**Q: Two quick ones on Claude Managed Agents workflow runs: where do I watch them, and how do I kill one?**

Watch them on the session's event stream, which is where Claude Managed Agents (beta) reports on workflow runs. A workflow run is the background execution of a program that the agent wrote to coordinate many agents, and its events show up on the event stream of the session it belongs to.

Stopping goes through the agent. Ask the agent that the session runs to stop the run. For example, if a run is reviewing the wrong set of contracts, tell the agent to stop that run.